**Q: When I pass an issue to Claude in Slack, I often don't know yet whether it's ours to fix. How do I word the request so it isn't a dead end?**

Write both outcomes into the prompt. Tell Claude Tag, which you address in Slack as `@Claude`, what to deliver if a fix is possible and what to deliver if it isn't:

```text
@Claude investigate this. If it's something we can fix, open a draft PR; if not, post who owns it and why it's theirs.
```

If the problem is fixable, you get a draft pull request. If it isn't, you get the owner and the reasoning behind that. Because the message covers both branches, the result is useful either way.